A crossword-construction tool runs on Claude Opus 4.8 and already appends system-role messages partway through chats. Its author now wants light reasoning for clue brainstorming and heavier reasoning for filling a grid, without losing the cached conversation.

The Claude API feature that fits is per-message effort: a `role: "system"` message with `content: []` and `output_config: {effort: ...}`, under the beta `mid-conversation-output-config-2026-07-01`. Claude Opus 4.8 is not on its model list, so support for ordinary mid-conversation system messages should not be taken as support for this beta. Ten models are listed:

- Claude Fable 5.1 and Claude Fable 5.2
- Claude Mythos 5.1 and Claude Mythos 5.2
- Claude Opus 5, Claude Opus 5.5 and Claude Opus 5.6
- Claude Sonnet 5.5 and Claude Sonnet 5.6
- Claude Haiku 5.5 with thinking on

The author should choose from these and also confirm that the deployment platform supports the feature.